Guru appears in the Claude marketplace at claude.com/marketplace/plugins/guru. Its listing sums up the integration in one line: "Search and interact with your company knowledge." The page offers an "Add to Claude" option, and the connection itself runs through Guru's MCP Server, which links Anthropic's Claude to a company's knowledge layer.